`GET /v1/organizations/rbac_groups/{rbac_group_id}` reads one Claude Enterprise (claude.ai) group through the Admin API, including the custom roles attached to it. The collection form, `GET /v1/organizations/rbac_groups`, reads the enterprise's groups and the roles attached to each. Those attachments are visible but not editable by API. Attaching or detaching a custom role is done in claude.ai organization settings at https://claude.ai/admin-settings.